**If I quit Claude Code with a dev server running as a background task, will it be left orphaned? My start script uses `setsid`.**

Quitting takes care of it: Claude Code automatically cleans up background tasks when it exits. On macOS and Linux, that covers your `setsid` case too. When Claude Code stops a task at exit, or when you stop one yourself from `/tasks` (the view of running shells and subagents), processes that detached from the task's shell also stop, including ones started under `setsid` or `timeout`.

If you'd like the server to stay up, background the session instead of exiting it. Your background tasks then keep running in the background session.